# Retrospective: a repository cleanup agent on Claude Opus 4.8

This example retrospective follows a coding agent asked to modernize error handling across a repository's modules. The team recorded three observations and three prompt changes.

**Observation 1: files were read one after another.** The agent had subagents available, meaning helper agents that take on delegated work, yet it rarely used them. Claude Opus 4.8 tends to spawn fewer subagents by default. The behavior is steerable, so the team stated when delegation is wanted and when it is not:

```text
Do not spawn a subagent for work you can complete directly in a single response (e.g. refactoring a function you can already see).

Spawn multiple subagents in the same turn when fanning out across items or reading multiple files.
```

**Observation 2: a single module got the new error format.** The task showed the desired format for one module and never mentioned the rest. Claude Opus 4.8 does not silently generalize an instruction from one item to another. The fix was to name the scope, on the pattern of "Apply this formatting to every section, not just the first one." The revised task asked for the format in every module.

**Observation 3: a leftover status rule.** The system prompt still carried "After every 3 tool calls, summarize progress." Claude Opus 4.8 gives users more regular, higher-quality updates across long agentic traces, so scaffolding that forces interim messages is worth a trial removal. The team deleted the rule. Reviewers then wanted shorter updates that named the files touched, so the team described that format explicitly in the prompt and added examples, which is the remedy when the length or contents of updates don't fit the use case.